A logistics startup has a route-planning agent whose optimizer takes several minutes. The new code works in staging on `claude-opus-5-6`, but production, still configured with a model older than Claude Opus 4.8, fails with a 400 error.

The new code uses async tools on the Messages API, which those older models don't support. Three things in a request trigger the 400 error on such a model:

- the wait tool, `{ "type": "wait_20261101", "name": "wait" }`, which Claude calls to pause until a result arrives
- a running result, meaning a `tool_result` block with `status: "running"`
- a late result, meaning any result for a call after the one in the `user` message right after that call

Declaring the wait tool is enough to cause the error, even before the optimizer is called. Moving production to Claude Opus 4.8 or a newer model, such as `claude-opus-5-6`, removes this cause.